**Who should I assign the CMEK ticket to?**

*I'm a project manager and figured any developer on our Claude account could pick it up.*

It has to go to someone holding the right role for your product. Customer-managed encryption keys (CMEK), which let Anthropic encrypt certain data at rest with a key in your own cloud, require these roles for setup:

| Product | Required role |
|---|---|
| Claude Enterprise | Owner or Primary Owner |
| Claude Platform | Organization Admin |
| Claude Platform on AWS | Admin |
| Claude Models on Google Cloud (Anthropic managed) | Claude Admin (`roles/claude.admin`) |

Add a step to the ticket for contacting your Anthropic account team, which is how an eligible organization gets CMEK turned on.